An organization owner at a municipal library system finds a setting that she can't edit on the Config page in Claude for Government. She asks the tenant administrator to release it, and he replies that he never touched it and can't change it either.

The label on the setting reads **Locked by Anthropic**. Normally a lock is something a higher level, such as the tenant, applies so that lower levels can't change a setting, and it is marked with that level. This label means that Anthropic applied the lock at the application level rather than their own tenant.

It appears on features that are not available in Claude for Government. Only Anthropic can change or unlock those settings, so neither the owner nor the tenant administrator has anything to adjust in the admin portal.